**Opting out of interleaved thinking and provider-specific model names**

Users who did not want interleaved thinking in Claude Code gained a way to opt out on May 22, 2025. From that update, model references also matched the provider in use, so Bedrock showed Sonnet 3.7 while Console showed Sonnet 4. Both changes belonged to Claude Code 1.0.1, and the opt-out it added was named `DISABLE_INTERLEAVED_THINKING`.